During office hours, a student tells her computer science lecturer that she can show NP lacks small circuits: simply guess an x that no small circuit computes. The lecturer needs a short explanation of what breaks.

The math-olympiad plugin in anthropics/claude-plugins-official uses this case in its `verifier_patterns.md` file to illustrate Pattern 35, "Count quantifiers before diagonalizing". The argument under review says "Find an x not computed by any small circuit". Verifying that "no small circuit computes x" is a ∀ (for all) statement over circuits, so the diagonalizer lies in Σ₂, not in NP.

The file says this is why Kannan's result gives Σ₂ᴾ ⊄ SIZE and not NP ⊄ SIZE. The lecturer can ask the student to write her diagonalization as a formula and count its quantifier alternations, which is how the pattern is run.